Every member of an organization may find new entries in their design system menu in Claude after design systems arrive from standalone Claude Design. That happens to most design systems that were published and not private, which become shared with the whole organization. Individual plans see no sharing at all. The cause is the Organization-wide sharing setting being on when the move took place.